# Design note: daily order report on Google Cloud (Anthropic managed)

**Goal.** Produce `report.md` every weekday morning by creating a deployment through the Managed Agents beta.

**Endpoint and credentials.** On Google Cloud (Anthropic managed), the project and workspace are path segments under `claude.googleapis.com`, the location is `global`, and the path ends in `/invoke/v1/deployments`. The bearer token is the output of `gcloud auth application-default print-access-token`.

**Where the task lives.** The instruction goes in `initial_events`, the list of events delivered to every new session immediately after creation. We send one event of type `user.message`, and its `content` array contains one `text` block.

**Agent reference.** We follow Anthropic's example and pass an object with `id` and `"type": "agent"` but no version. In the sample 200 response, the agent returns as `{"id": "agent_011CZkYpogX7uDKUyvBTophP", "type": "agent", "version": 1}`. We will log that resolved version so that we know which one the deployment uses.

**Request.**

```bash
curl https://claude.googleapis.com/v1/projects/$ANTHROPIC_GOOGLE_CLOUD_PROJECT/locations/global/workspaces/$ANTHROPIC_GOOGLE_CLOUD_WORKSPACE_ID/invoke/v1/deployments \
    -H 'Content-Type: application/json' \
    -H 'anthropic-version: 2026-10-21' \
    -H 'anthropic-beta: managed-agents-2026-04-01' \
    -H "Authorization: Bearer $(gcloud auth application-default print-access-token)" \
    -d '{
          "name": "Daily order report",
          "agent": {"id": "agent_011CZkYpogX7uDKUyvBTophP", "type": "agent"},
          "environment_id": "env_011CZkZ9X2dpNyB7HsEFoRfW",
          "initial_events": [
            {
              "type": "user.message",
              "content": [
                {"type": "text", "text": "Compile yesterday'\''s orders into report.md."}
              ]
            }
          ],
          "schedule": {
            "type": "cron",
            "expression": "0 9 * * 1-5",
            "timezone": "America/Los_Angeles"
          }
        }'
```

The IDs shown are sample values and will be replaced with our own agent and environment.